**My stream handler treats block zero as the reply. Safe on Claude Opus 5.6?**

*It's been solid on Claude Opus 4.8, and I don't send a `thinking` parameter.*

It will break. On Claude Opus 4.8, 4.7, 4.6, 4.5 and 4.1, thinking is off unless requested, so code from those models especially needs this check. Claude Opus 5.6 has thinking on for every request, even when `thinking` is omitted, so any response can open with `thinking` blocks. A stream handler that assumes the first block is text fails, and so does `content[0].text` in non-streaming code.

Select blocks by their `type` rather than their position. For a non-streaming response in the Python SDK:

```python
for block in response.content:
    if block.type == "text":
        print(block.text)
```